**Q: My scanned page is 1075x1520. Both sides are below 1568, so a pre-4.7 Claude model leaves it alone, correct?**

No, it is resized to 924x1307. The standard image tier, used by all models other than Claude 4.7 and later, has two limits: 1568 px on the long edge and 1568 visual tokens. Tokens are counted as `ceil(width / 28) * ceil(height / 28)`, and your scan costs 39 * 55 = 2145. At 924x1307 it costs 33 * 47 = 1551, which fits.

Full HD screenshots catch people in a similar way. On the standard tier a 1920x1080 capture becomes 1456x819, not the 1568x882 that edge scaling suggests, because 1568x882 would still need 56 * 32 = 1792 tokens. Any coordinates Claude returns for these images refer to the resized dimensions.